**How late can I start a background compaction?**

*I like to use as much context as possible, so my plan is to trigger the async summary right when the window is nearly full. Reasonable?*

Start it sooner. In background compaction, a beta feature of the Claude Messages API, sending the compaction request doesn't shrink anything yet. The conversation continues on its full history and keeps getting longer until the summary block arrives and you swap it in. Every turn taken during that wait has to fit alongside the uncompacted history. So send the compaction request at a point when the context window can still hold the turns that will come in before the swap.